**Two laptops, two app versions, one Claude Code version**

A support technician at a game studio gets a ticket: two programmers see different behavior in their coding sessions. One laptop runs Claude Desktop v4.29.0 and the other runs v4.4212.0, so the technician's first guess is that the newer app brought a newer Claude Code with it.

That guess can be ruled out. Claude Desktop bundles a specific version of Claude Code, and these two releases bundled the same one. Claude Desktop v4.29.0, released on 2026-10-27, bundled Claude Code version 2.1.309. Claude Desktop v4.4212.0, released on 2026-10-29, also bundled Claude Code version 2.1.309. An update from v4.29.0 to v4.4212.0 therefore left the bundled Claude Code version unchanged, and the technician can record 2.1.309 for both machines and look for the difference elsewhere.